Can the second model pick up the first model's reasoning after a Claude API request is declined by a safety classifier and retried elsewhere? Usually it can't. An application that moves a refused conversation to a different Claude model shouldn't rely on that reasoning being available there. The reasoning in question is the first model's thinking, and the model that takes over is called the fallback model.